**Tool reference: Webex Suite MCP for Claude**

The Webex for Claude listing in the Claude marketplace names 21 tools for the Webex Suite MCP. Sixteen carry the prefix `webex-`, and five carry the prefix `vidcast-` for Vidcast video content. The listing presents them as one alphabetical list, and they are grouped here by subject.

**Vidcast (five tools).** Two tools list videos, one searches them, and two get material from a video.

```
vidcast-list-my-videos
vidcast-list-shared-with-me
vidcast-search-videos
vidcast-get-video-transcript
vidcast-get-video-highlights
```

**Meetings (six tools).** These names refer to meetings themselves, to their status and summaries, and to recordings and transcripts.

```
webex-list-meetings
webex-manage-meeting
webex-get-meeting-status
webex-get-meeting-summary
webex-list-recordings
webex-list-transcripts
```

**Messages and spaces (six tools).** Messages and spaces each have a get tool and a search tool. Two further tools manage spaces and membership.

```
webex-get-message
webex-search-messages
webex-get-space
webex-search-spaces
webex-manage-space
webex-manage-membership
```

**Files (three tools).** Uploading, downloading and sharing each have a tool of their own.

```
webex-upload-file
webex-download-file
webex-share-file
```

**Webhooks (one tool).** A single tool remains outside the other groups.

```
webex-manage-webhook
```

Adding the meeting, message and space, file and webhook groups gives six, six, three and one, which accounts for all sixteen `webex-` tools. With the five Vidcast tools, the total comes to 21.